**Q: I left the IP settings out of my MCP Tunnels gateway config. I assume that means it will connect to any address?**

It won't. In MCP Tunnels (private beta), the MCP Gateway validates upstream IPs to help prevent server-side request forgery (SSRF). The field `upstream.allowed_ips` lists the CIDR ranges that the gateway may connect to, and when omitted it defaults to the RFC 1918 private ranges. An upstream that resolves outside the allowed ranges produces "IP validation failed" in the gateway logs.

```yaml
upstream:
  allowed_ips:
    - 10.0.0.0/8
```

A separate field, `upstream.disable_ip_validation`, disables IP validation entirely and defaults to `false`. For a legitimate server outside the ranges, add its CIDR range to `allowed_ips`, and use the smallest ranges that cover your MCP servers.